Hana, a site reliability engineer, has decided that Claude Code is worth using and asks her teammate Oskar to teach her everything. Oskar starts outlining a multi-part course and quickly sees that he has no time to deliver it.

He does not need to. Anthropic's Claude Code champion kit describes a champion, the teammate who shares examples and answers questions, as the warm introduction rather than the onboarding program. When someone moves from "should I try this" to "how do I become effective with it", the champion points them to two official pages: the Quickstart at `code.claude.com/docs/en/quickstart` and Common workflows at `code.claude.com/docs/en/common-workflows`. Their short sections cover features that are useful but hard to discover alone, so Oskar sends Hana both links.